A game studio's tools engineer, Tomasz, likes having several Claude Code instances work on a build pipeline together. His habit is to launch many of them and paste a long project briefing into each one's opening instructions. His manager has asked him to bring the cost down.

The feature he uses is agent teams, and three habits keep its cost manageable. First, he should use Sonnet for the teammates, the separate instances in the team, because it balances capability and cost for coordination tasks. Second, he should keep the team small. Third, he should keep spawn prompts focused. A spawn prompt is the instruction that a teammate starts with, and everything in it adds to that teammate's context from the start. Teammates already load CLAUDE.md, MCP servers and skills automatically, so Tomasz can drop whatever in his briefing repeats them.